**Q: I benchmarked with the public tau2-bench harness out of the box, so my costs already reflect prompt caching, don't they?**

They don't: as shipped, the harness resends the whole conversation uncached each turn. On September 8, 2026, Anthropic toggled on two cache breakpoints, one on the system prompt and one on the latest message, which is the setup the Claude API skill's `cost-optimize` command had produced. On the retail domain, Claude Sonnet 5 at default effort fell from $0.223 to $0.062 USD per task, 72% less.

The pass rate went from 79.2% to 76.0%, and every cached run scored at or below every uncached run. That gap of under 4 tasks sits inside the 85-to-93-of-114 spread of identical cached runs, so it is too small to measure at that sample size.